**Q: If my MCP server can't reach the authorization server's keys, I return 401 since the token can't be verified. Reasonable?**

Return a `5xx` status instead. When a protected Model Context Protocol (MCP) server can't reach the JWKS endpoint (the signing keys) or the token introspection endpoint, a `401` makes users log in again, and logging in doesn't fix an outage.

The example servers in the MCP authorization guide differ here. The TypeScript and Python examples return `5xx` in this situation. The C# example does so only until it has downloaded the keys once, so don't count on a `5xx` from it after that point.